**Q: My Claude Managed Agents session is waiting on a custom tool call marked `ask`, and the SDK's session tool runner isn't executing it. Shouldn't the runner sort that out?**

It's waiting for you. The session tool runner (Python, TypeScript, Go) runs custom tool calls, but the decision on an `ask` stays with your own event loop, which must allow or deny each one by sending a `user.tool_confirmation`. The latest SDK holds an `ask` call until your code sends it; an older one can run every call, even a denied one, so upgrade before setting `auto` or `always_ask`.

Watch `evaluated_permission` on each `agent.custom_tool_use` event. An `ask` isn't limited to `always_ask` tools: the `auto` permission policy can return it as well.